People who relied on Sonnet 4.6 and can no longer pick it in Claude or Claude Code have a recommended successor: Claude Sonnet 5.5. Anthropic named it as the replacement when it took Claude Sonnet 4.6 out of the Claude model selector and the Claude Code model list in December 2026. That withdrawal applied only to some plans (Free, Pro, Max, and Ultra in Claude; Pro, Max, and Ultra in Claude Code), so Sonnet 4.6 remains available on Team and Enterprise plans and through the API.